**Two columns in my feature cheat sheet are still blank**

*I'm learning Claude Platform and keeping a table of features. For Agent Skills, what goes under "zero data retention" and "HIPAA"? I was going to put yes for the first.*

Put "not eligible" in both columns. Agent Skills are not covered by zero data retention (ZDR) arrangements, and they are not eligible for HIPAA either. Skill data, meaning Skill definitions and execution data, is retained according to Anthropic's standard data retention policy.

If your table has room for scope, the status applies to these endpoints:

- `/v1/skills`
- `/v1/messages` with `skills`

A Messages API request that uses Skills therefore has the same status as a call to the Skills endpoint.